# Questions and Answers: The iOS Video SDK Skill in the Zoom Plugin

**Where does the skill live?**
The skill named `zoom-video-sdk-ios` belongs to the Zoom plugin, a partner-built Claude plugin kept in Anthropic's knowledge-work-plugins repository on GitHub. Its file is `skills/video-sdk/ios/SKILL.md` inside the plugin's directory.

**What kind of project is it for?**
Its subject is the Zoom Video SDK in native iOS apps. It applies when a team is building a custom iOS video session, with the UI fully under the app's control, session auth based on tokens, and media and participant flows driven by events.

**Is it marked as something a user invokes?**
No. The skill's front matter carries the setting `user-invocable: false`.

**Which trigger phrases does it list?**
Five phrases appear under `triggers`: "video sdk ios", "zoom video ios", "ios custom video", "xcframework video sdk" and "ios video session".

**Does it offer a short checklist?**
Yes. The skill's "Operations" heading links a file called `RUNBOOK.md`. The entry reads:

```markdown
- [RUNBOOK.md](RUNBOOK.md) - 5-minute preflight and debugging checklist.
```

The runbook is therefore presented as serving two purposes, preflight and debugging, and as taking five minutes.

**Where does it point for broader guidance?**
Among its key sources, the skill names `../SKILL.md`, one directory up, as the "Broader guide", alongside Zoom's iOS Video SDK docs and API reference.